**Q: A summary is an easy job, so I was going to send my on-demand compaction request on the Claude API to a different model with a shorter system prompt. Good idea?**

Keep the settings the same instead. An on-demand compaction request (beta `compact-2026-09-04`) should match the conversation it summarizes in model, system prompt, thinking, effort and `cache_control`. Matching them lets the request read the conversation's cached prefix, the opening part of the prompt that prompt caching has already stored. A simple way to guarantee this in Python is to build both kinds of request from one dictionary, here `shared`, which holds those settings and `max_tokens`:

```python
summary = client.beta.messages.create(
    **shared,
    messages=list(history),
    betas=["compact-2026-09-04"],
    compaction={"type": "summarize"},
)
```